# Worked example: the timeline of a disabled encryption key

An organization on the Claude API uses organization webhooks (beta) and subscribes to both events for customer-managed encryption keys (CMEK). Two workspaces share one key, and each receives about one Messages API request a minute. The timings below are the usual ones at that traffic level, and quieter workspaces make both events slower.

**08:50.** An engineer disables the key in the organization's key management service (KMS). Messages API requests keep succeeding, which is possible for up to 1 hour after a key stops working.

**09:14.** `external_key.failed` arrives because the KMS keeps refusing Anthropic's use of the key. This falls inside the usual window of 30 minutes. Its `created_at` is `2026-11-20T09:14:07.482913Z`, the time of Anthropic's first send attempt, which says nothing exact about the 08:50 change. Members who can manage encryption keys also get the email that usually accompanies the event. It names one workspace, and the team doesn't treat that as the full list, because the email might omit some.

**09:20.** After validating the key, the team lists workspaces with `include_default=true`, finds two with the key's ID in `external_key_id`, and sends a Messages API request in each with an API key that can act there. Both succeed, which doesn't prove health this early.

**10:14.** An hour after the event, they resend both requests and get `cmek_key_disabled`.

**10:30.** The key is enabled again. Errors continue for a few minutes, then the repeated checks pass.

**About 11:00.** `external_key.recovered` arrives, roughly 30 minutes after the key began working again.